The `mcp-server-typescript/` quickstart wraps the Claude Managed Agents Sessions API as nine MCP tools. With them, Claude Desktop, Claude Code, or claude.ai can list the agents in a workspace, start sessions, and relay messages to those sessions. Eight tools map 1:1 to endpoints, and the ninth, `wait_for_idle`, turns the event stream into one request/response call. The server creates no agents of its own. Its HTTP entrypoint binds loopback by default, and `ALLOWED_AGENT_IDS` limits which agents a bearer-token holder can reach.